**Q: There's a `resource_arn` on Anthropic's Bedrock memory store data source. I've been treating it as the IAM role tied to the store. Correct?**

That reading is mistaken. In the Anthropic Terraform provider (public beta), `resource_arn` on `anthropic_beta_bedrock_memory_store` is the ARN of the memory store itself, not of an IAM role. A memory store here is a named container for agent memories on Amazon Bedrock.

The attribute is a read-only String, and its value never changes. It is not always present, though: `resource_arn` is null for a store that was created without one, so a configuration that reads it should allow for null.